After running a demo, a DevOps contractor starts editing real policy files and finds the checks failing with a note that they are reading a copy. In the openshell-policy quickstart of anthropics/claude-quickstarts, this is by design. The demo never changes the tracked `policy/` tree. Instead, `make keys` copies it to `state/demo/`, and every `make` target uses that copy for as long as it exists.

`make check` and `make sign` say when they are reading the copy, and they fail if `policy/` has changed since the copy was made. The fix is to remove `state/demo/` before starting on her own profiles, the per-agent policy folders. To confirm which files are in play, she runs:

```sh
agentpolicy status
```

It prints the policy directory and the ledger it used.